**The system prompt paragraph that comes with the wait tool**

Declaring the wait tool in `tools`, which async tools on the Claude Messages API require, might cause the API to add a short paragraph to the system prompt. Its accounting is unusual: it doesn't count toward input tokens, yet it takes up some of the context window. The application has no work to do for it. Neither this paragraph nor the short text that the API adds to running and late results is something that application code writes or parses.